**Members lost a plugin overnight and we uploaded nothing. Last week its scan said `warn`, today it says `fail`. How?**

One cause fits what you describe: the version had a failed content scan that someone allowed in claude.ai, and it has since stopped being allowed. While allowed, the Plugins API (Claude Enterprise only) can report such a scan as `completed` with `warn`. When the version stops being allowed, the API reports the verdict of its newest completed scan.

If the version is the one being served and that verdict is `fail` or `unknown`, the plugin is withheld from members. No earlier version is served in its place. To see the current result, read the version:

```
GET /v1/organizations/plugins/{plugin_id}/versions/{version}
```